A university department's administrator wants to post a notice inside Claude Desktop and lower the token limit during grant season, without making researchers close their work. She manages Claude Desktop 3P, which sends requests to the university's inference provider, from Anthropic's Enterprise Admin Console.

Both edits are safe to make mid-day: the banner and the token limit are among the settings that apply to a running Claude Desktop without a relaunch. On Claude Desktop 20.10192.0 or later, the same holds for turning Auto mode on or off and for turning on artifacts, Design, or Slides.

One exception matters if she bundles edits. When another change needs a relaunch, a feature that she turns on waits for that relaunch. Turning on Slides alongside a setting that requires a restart means Slides arrives only once the app relaunches.